**When Claude Code ignores Enterprise Admin Console settings**

Claude Code can stop applying an organization's Enterprise Admin Console settings on devices where an administrator has deployed Claude Code managed settings to keep the sessions of Claude Desktop on third-party (3P) users, such as `cleanupPeriodDays` at `36500`. This affects devices whose developers sign in to the console from Claude Code. To prevent it, the administrator includes the organization's ID in those same managed settings, in the same deployment, as the value of `forceLoginOrgUUID`.